The **Claude Science** plugin, part of the **Claude Science: Research and analysis** set in Claude, comes with skills, which are instructions Claude loads when a task calls for them. You use one of these skills by asking for what you want in the chat. An example request is "Use Claude Science to review the literature on this topic."